**The prefix check case test: setup**

The prefix check case test shows whether a Claude API request with an invalid thinking block gets a 400 error or no error. It's meant for the models where either is possible: Claude Fable 5.1, Claude Opus 5.5, Claude Sonnet 5.5, and Claude Haiku 5.5.

1. Take a conversation holding a thinking block from one of those models.
2. Change or add the `system` prompt. The block now fails the prefix check, which requires the content before it to be unchanged.
3. Send it to the same model with the `thinking-binding-controls-2026-08-01` beta header, leaving `prefix_mismatch_behavior` unset.